# Walkthrough: giving a research team its own workspace on Claude Platform on AWS

A platform team wants Terraform to create a workspace named `research` on Claude Platform on AWS and then manage resources inside it. The Anthropic Terraform provider does this in three stages.

**Stage 1: the first workspace, by hand.** The provider block needs a `workspace_id` before it can do anything, so the team creates its first workspace in the AWS Console. It notes the workspace's ID and its AWS region, which becomes the value of `aws_region`.

**Stage 2: a configuration that creates the new workspace.** With `platform = "aws"`, none of the four provider arguments can be dropped.

```hcl
provider "anthropic" {
  platform       = "aws"
  aws_region     = "us-west-2"
  aws_account_id = "123456789012"
  workspace_id   = "wrkspc_01AbCdEf23GhIj"
}

resource "anthropic_workspace" "research" {
  name = "research"
}
```

The `research` workspace lands in `us-west-2`, because `anthropic_workspace` uses the region in the provider block's `aws_region`.

**Stage 3: a second configuration that uses it.** After the first apply, the team passes the new workspace's ID to the provider block of a separate configuration.

```hcl
variable "research_workspace_id" {
  type = string
}

provider "anthropic" {
  platform       = "aws"
  aws_region     = "us-west-2"
  aws_account_id = "123456789012"
  workspace_id   = var.research_workspace_id
}
```

Both configurations sign their requests with AWS credentials. Since neither block sets `aws_profile`, the default AWS credential provider chain supplies them. An engineer who keeps several AWS profiles can name one in `aws_profile` instead. Whichever route is used, credentials from an account other than `123456789012` cause the provider to stop, and credentials from the right account still need the permissions in the IAM policies for Claude Platform on AWS.